Work that keeps getting pushed out because a team lacks bandwidth can finally be completed, Anthropic says, when @Claude manages it in Slack. In channels the team never had time for, Claude can monitor backlogs, triage alerts and bring forward the items that need a human's review. The product Anthropic makes this claim for is Claude Tag.